**Docker Compose tunnel setup: one host runs it**

Setup, the Docker Compose component that writes a certificate authority (CA) and the proxy's server certificate for a Claude Enterprise MCP tunnel, is meant for the install's first host alone. Running it on an added host carries two risks. The tunnel can end up with a second CA, and the certificate on that added host can be replaced. Whenever a repair step calls for running setup again, do it from the deployment directory on the first host.